**Q: What makes a tool event in Claude Managed Agents come through with `evaluatedPermission` set to `ask`? I see it on some calls in my PHP logs and can't spot the pattern.**

Two situations produce it, and both depend on the tool's permission policy:

1. The policy is `always_ask`.
2. The policy is `auto`, and it made no determination for that particular call.

If your agent uses `auto` (set in the PHP SDK with `BetaManagedAgentsAutoPolicy::with()`), the second case explains why only some calls ask. In both cases the call is paused until your code sends a confirmation of `allow` or `deny`. This applies to `agent.tool_use` and `agent.mcp_tool_use` events. When nobody is watching the run, answer `deny`, and never answer `allow` to every paused call.